A developer at an online florist wants a script that changes a stored value in Zoom Contact Center before a holiday rush, and first checks what the value currently is. He is unsure whether reading and changing fall under the same permission.

They are listed under different ones. Zoom Contact Center has APIs for variables and variable groups, and the classic OAuth scope reference in the Zoom plugin for Claude (`classic-scopes.md`) assigns them to two scopes. The scope `contact_center_variable:read:admin` ("View all contact center variable information") covers Get a variable, List variables, Get a variable group and List variable groups. The scope `contact_center_variable:write:admin` ("Manage all contact center variable information") covers Create, Update and Delete a variable, and Create, Update and Delete a variable group. His script calls Get a variable under the read scope and Update a variable under the write scope, so it requests both.